**I'm new to running Claude Desktop behind a gateway and found `inferenceGatewayAutoModeServerChecks` in our profile. What does it do, and is it current?**

It is a boolean configuration key, labeled **Server-side Auto mode checks**, for Claude Desktop on third-party (3P) with an LLM gateway. It has been available since version 4.16336.0. Turned on, it makes the app send session details with requests so that your provider checks risky actions.

The key is deprecated for Auto mode. Its off value will cover only shell commands outside Auto mode, so don't count on it to switch off server-side checks for Auto mode itself. The setting that replaces it is **Allow Auto mode**. While the key is off, Manual shell commands in the Claude tab get no check.